"Wonderful food, but we waited forty minutes past our reservation." A restaurant owner reading this three-star review is tempted to thank the diner for praising the menu and leave it there.

Anthropic's Small Business plugin treats this as a mixed review, one containing both praise and a complaint. Its review-reputation skill says to answer both halves honestly. The skill observes that owners tend to reply only to the compliment, which reads as ducking the complaint. Its example shows the shape:

> Thanks for the kind words about the install. You're right about the scheduling — we double-booked that Thursday and you paid for it. We've moved to same-day confirmation calls since. — Ray

A draft for the restaurant would follow the same approach, acknowledging the praise for the food and then addressing the forty-minute wait directly.